**Prefix check scope: managed history versus a self-built `messages` array**

The Claude Fable 5.2 prefix check, which returns a 400 error when thinking blocks come back after a mid-conversation edit, asks for work only from code that assembles `messages` itself. Such code should be examined for anything that alters the system prompt, the tools or the history between requests. Where Claude Code, claude.ai, Claude Managed Agents or the Claude Agent SDK manages the conversation history, nothing has to change on account of this check.